**Q: Claude generated a great orchestration for a dynamic workflow yesterday. Is it gone now, or can my team use it again?**

You can keep it. The JavaScript script that Claude Code writes for a dynamic workflow is a file on disk, and the Workflow tool's result includes the path to the persisted script. Open it, read it and edit it like any other file.

To share it, save the script into your project's `.claude/workflows/` directory and commit it. From then on, anyone working in that project, whether a person or an agent, can re-run the same orchestration by name. A fact-check workflow built for one investor update, for example, becomes something the whole team can run again.